**We have production orders and maintenance tickets, and everyone at our plant calls both "work orders." How does the claude-for-manufacturing downtime record avoid mixing them up?**

It gives them separate fields. The optional `production_wo` is the production work order that the stoppage interrupted, when known. It is normalized and paired with `production_wo_verbatim`, which holds the value as the source system wrote it and is null whenever `production_wo` is null. The optional `maintenance_wo` is the maintenance ticket, if one exists, and the downtime record contract says that it is never named `work_order`. The contract's worked example shows all three fields:

```yaml
production_wo: WO-88240
production_wo_verbatim: "88240"
maintenance_wo: LMB-14103
```

Here WO-88240 is the interrupted production order and LMB-14103 is the maintenance ticket.